**New here. What exactly is an "artifact," and do I have to be in Cowork to get one?**

An artifact is an interactive page that Claude writes and that the Claude Desktop application displays on your device. On Claude for Government, you can get artifacts in both Chat, the mode for simple conversations, and Cowork, the mode for longer tasks with a local workspace folder.

Where the page appears matters for a security review. Chat and Cowork run shell commands and model-written code inside a sandbox, which is a dedicated local virtual machine, but the application displays an artifact outside that sandbox. Artifact files are created in the user files directory, which is `~/Claude` by default.